Halfway through `/login`, a firmware developer picks the Anthropic Console account, and Claude Code (v2.1.242 or later) asks how he wants to sign in. He sees two choices and can't tell what separates them.

Both routes sign him in to the Claude Console in the browser. They differ in what Claude Code stores afterwards:

- **Sign in with your Console account**, labeled `(recommended)`: Claude Code keeps the OAuth token from that sign-in, stores it as an Anthropic profile, and creates no API key.
- **Create an API key**, labeled `(legacy)`: Claude Code creates a Console API key for him and stores it with his other credentials.

He takes the recommended route after unsetting `ANTHROPIC_API_KEY`. One exception applies: if his organization had turned off sign-ins without an API key, he would have to choose **Create an API key**, because the other route would fail.